Imagine that a developer finishes installing an MCP tunnel in Claude Enterprise and then notices that the ID recorded by setup isn't the intended one. The fix is to change the stored value to the right one. An incorrect domain gets the same treatment, because it is also a value that setup stores. Guidance for both mistakes appears under Wrong domain or ID, among the reference topics for these tunnels.